No DNS query and no connection leave the host for a request that was malformed, timed out, was refused or was denied. Name resolution and the upstream connection both wait until the decider, an external process holding the policy, has returned an allow verdict. That ordering, verdict first and network second, belongs to the security model of srt-proxy, the HTTP proxy in Anthropic's Sandbox Runtime.